With a stored agent ID in hand and no need for a particular agent version, Go code can start a Claude Managed Agents session by passing that ID as a string. The parameters for `client.Beta.Sessions.New` have an `Agent` field, which in the Anthropic Go SDK is a union type with one field per accepted form. The string form is the `OfString` field of `BetaSessionNewParamsAgentUnion`, filled in here from an `agent` created earlier:

```go
Agent: anthropic.BetaSessionNewParamsAgentUnion{OfString: anthropic.String(agent.ID)}
```